The culprit's name in a murder-mystery party game sits in the system prompt, marked as never to be revealed. The developer plans a custom summary prompt for long games, plus a "story so far" panel that shows players the result.

Both plans need care with on-demand compaction, the Claude API beta (header `compact-2026-09-04`) that summarizes a conversation on request. On Claude Opus 5.6 and Claude Sonnet 5.6, the default summarization prompt tells Claude to leave out values that the system prompt or system messages say not to reveal, and to keep the rule that protects each value. It lets the summary include what the user shared. A non-blank `instructions` string replaces that prompt entirely, so the custom text should give those same directions.

The panel should not display the summary. Confidential values can still appear in one, so it isn't for end users.